**Handling Desktop scheduled tasks without opening the task list**

While working in a local session of Claude Code Desktop, you may want to pause a recurring job or check what is scheduled without clicking through the sidebar. A sentence is enough, such as "pause my dependency-audit task" or "show me my scheduled tasks." Creating a new task and editing an existing one work by request too. The method is simply to ask Claude, and its condition is that the session be a local Desktop session.